Vuetify MCP provides two tools for upgrading Vuetify projects:

```
get_upgrade_guide
get_v4_breaking_changes
```

The Claude marketplace listing for this official hosted Model Context Protocol server counts v3→v4 upgrade guidance among the content that it makes available to clients. It also names migrating a v3 project as one of the situations in which an agent should use the server.